**Can an app's users bring their own Claude account for payment?**

As of November 17, 2026, they could, provided that their organization paid Anthropic directly for API usage. Such a customer linked their Claude organization to the developer's app and paid for the Claude usage there. From the Claude Console, the customer could also limit how much the app spent or remove the link. Anthropic released this arrangement as a beta named Linked billing, with `user-profiles-billing-2026-10-01` as its beta header.